**Two requests before a workspace uses your S3 bucket**

Before a workspace can store Sealed Safety Data in your own Amazon S3 bucket, Anthropic has to approve the setup and the workspace has to be linked to it. With the Admin API for Enterprise Frontier Safeguards, a beta feature, approval comes from a request without a body: passing checks on the bucket, KMS key, and roles yield `available`. Linking happens per workspace and yields `active` on success, which is not by itself evidence that the change is in effect. These requests are called activate and attach, and they're sent in that order.